A batch script that calls the Claude API has to decide which failures to put aside for another attempt and which to log. The dividing line is status 500: at or above it the failure is a server error worth retrying later, and below it the script prints the error's message. In the Anthropic Python SDK both values come from `anthropic.APIStatusError`, as `e.status_code` and `e.message`. This handler is written below the specific ones, such as `NotFoundError` and `RateLimitError`.

```python
try:
    result = client.messages.create(...)
except anthropic.NotFoundError:
    print("Invalid model or endpoint")
except anthropic.RateLimitError:
    print("Rate limited")
except anthropic.APIStatusError as e:
    if e.status_code >= 500:
        print("Retry later")
    else:
        print(e.message)
```